**Q: We had a day where only some of the exports came through. How is the claude-for-manufacturing dashboard supposed to treat it in the charts and the weekly comparisons?**

The plugin's pulse day record marks such a day with `data_complete: false`. That flag is true only when the planning, production output and downtime exports each cover the whole production day. For an incomplete day, the contract tells the reader of the record to plot a gap for every null metric and to plot the non-null metrics marked as partial. For comparisons, the reader leaves the day out of week-over-week averages and says how many days each average rests on. The records come from the `morning-plant-pulse` skill and feed the Operations Command Center dashboard's trend panel and week-over-week movers.